**Q: Am I right that the grant-rfp-writer skill pulls reusable material out of my old proposals, not just a record of what I submitted?**

That's right. Besides indexing past submissions, the grant-rfp-writer skill in Anthropic's Small Business plugin extracts the pieces that can be reused. It looks for these:

- organizational background and history boilerplate
- program descriptions, by program
- staff bios
- past performance write-ups, by contract or grant
- logic models, theories of change and evaluation plans
- budget narratives and standard cost categories
- letters of support, along with who provided them

The material comes from applications and proposals that were lost as well as from those that won.